Mei is scoping a project to show her company's inventory site inside Claude. Warehouse staff sign in to that site and scan barcodes with a camera. Her draft plan assumes that people will arrive already signed in and that scanning will work as usual.

The feature she needs is an embedded site, a website that an MCP App loads in an `<iframe>` inside its view, which is one rendered instance of the app's UI in Claude. Both of her assumptions need attention before anyone builds:

* **Sign-in**: Claude passes no session to the embedded site, so Mei has to plan how users sign in to it.
* **Device features**: a connector's views can lose device features such as the camera. She should check which ones her connector's views lose before she promises barcode scanning.